**Speeding up slow pandas work with a ClickHouse plugin skill**

Slow pandas code, or a need to filter, group, aggregate or join tables held as a pandas DataFrame, parquet, csv, Arrow or json, is the situation one skill in Claude's marketplace is written for. What it supplies is chDB DataStore, presented as offering the same pandas API. That skill is `chdb-datastore`, and it comes as part of the ClickHouse Best Practices plugin.